Your team's responses can't be permanently deleted by the transcripts and review roles in an Enterprise Frontier Safeguards (EFS, beta) customer-owned Amazon S3 bucket, but much around them can. Those roles are able to erase Transcripts, Safety Cases, summaries, and Safety Notices for good, and the media-erasure role can do the same to object versions under `media/`. The bucket policy blocks permanent version deletes for everyone under `slab/` alone, through its `NobodyHardDeletesSlabVersions` statement, and other prefixes get no equivalent.